**Q: I've got single tool calls working in the Anthropic Python SDK. What does the code look like for returning results when Claude calls several tools in parallel?**

Collect every `tool_use` block, append the assistant turn, then append one user message with a `tool_result` for each call. Here `MESSAGES` is your conversation list and `response` came from `client.messages.create`. The `get_weather` and `get_time` functions are your own tool implementations.

```python
def process_tool_call(tool_name, tool_input):
    if tool_name == "get_weather":
        return get_weather(tool_input["location"])
    elif tool_name == "get_time":
        return get_time(tool_input["location"])
    else:
        raise ValueError(f"Unexpected tool name: {tool_name}")

tool_calls = [block for block in response.content if block.type == "tool_use"]
MESSAGES.append({"role": "assistant", "content": response.content})
MESSAGES.append(
    {
        "role": "user",
        "content": [
            {
                "type": "tool_result",
                "tool_use_id": tool_call.id,
                "content": process_tool_call(tool_call.name, tool_call.input),
            }
            for tool_call in tool_calls
        ],
    }
)
```

Then send `MESSAGES` in the next request. The same code works whether the turn held one call or several.